Someone who modifies a licensed font may name its Copyright Holders and Authors to acknowledge what they contributed. Using those names to promote, endorse or advertise the modified font otherwise requires their explicit written permission. This limit is Condition 4 of the SIL Open Font License Version 1.1, the license given for the third-party fonts listed in the notices file of Anthropic's anthropics/skills GitHub repository.